**Is Enterprise Frontier Safeguards generally available, and which terms cover it?**

It is not generally available yet. Enterprise Frontier Safeguards (EFS) is in beta. Your organization uses it under the agreement it has with Anthropic. Examples of such agreements are the Internal use only terms, the Commercial Terms of Service (https://www.anthropic.com/legal/commercial-terms), and the Service Specific Terms (https://www.anthropic.com/legal/service-specific-terms). If someone on your team is reviewing the legal basis before you set up EFS on Claude Platform, point them to your agreement with Anthropic and make sure they know that the feature has beta status.